Keybinding validation in Claude Code checks your custom shortcuts and writes a warning to the debug log when it finds a problem. Warnings cover:

- Invalid JSON
- Misspelled modifiers
- A space next to `+` in a key string
- Invalid context names
- Unknown action names
- Reserved shortcut conflicts
- Duplicate bindings in the same context

Start Claude Code with `--debug` to see the details of each warning.